Consider a team lead with no technical background whose colleagues already turn to AI as an assistant for completing tasks, which is called single-player mode. If that organization now wants to reach multiplayer AI, where agents work alongside people as a human-agent team, this lead matches the intended audience of a Claude Academy course. Innovators in the same situation fit too. The course built for them is "Building Effective Human Agent Teams (Beta)".